# Filter or group? Slicing Get Project Usage results

The Claude API endpoint `GET /v1/organizations/analytics/projects` (Claude Enterprise plan, API key with `read:analytics`) offers two ways to slice project activity. `filter[]` narrows the scope of the results, and `group_by[]` breaks projects out per member or per RBAC group.

| Question | Parameter |
|---|---|
| How was one project used? | `filter[]=project_id:{id}` with a `chan_...` id |
| What did one member do? | `filter[]=user_id:{id}` with a `user_...` id |
| What did one group do? | `filter[]=rbac_group_id:{id}` |
| Who was active in each project? | `group_by[]=user_id` |
| How do groups compare? | `group_by[]=rbac_group_id` |

**Choose `filter[]` when the subject is known.** Those three dimensions are the only ones supported. Two `project_id` entries mean either project, whereas a `project_id` entry plus a `user_id` entry requires both to hold. A group can be given as a bare UUID or as the tagged `rbac_group_...` id that responses and the spend-limits API emit. Membership follows time of usage: a user matches if they held the group at any point during each covered UTC day.

**Choose `group_by[]` for a breakdown.** Each grouped row gains the requested dimension value as an extra field, and paging still runs through `next_page`. Group rows can overlap, because a user counts toward every group held during a covered day, so their sum may exceed org-level totals.

Each parameter accepts at most 100 entries and answers an unsupported dimension with a 400.

**Skip both for a headcount.** An ungrouped row already has `distinct_user_count`. A user is active if they sent a message, or if a session or routine they started made a request to Claude. Failed or cancelled requests count only when their list price is above zero. In a date-range request (one using `starting_date`) the figure is an exact distinct count over the window and never a sum of daily values.